The Access Transparency feature shows an eligible Claude Platform customer when Anthropic personnel have accessed its data. Anthropic staff reach customer content only under defined conditions, and the feature is designed to let the customer see that access as an audit record delivered through the Compliance API. Not every organization can have it. Eligibility is described in the customer's contract terms, and the Anthropic account representative can also answer questions about it.